Two participants have dropped out of sight in a diabetes drug trial. One told the investigator he was done with the study, and the other simply stopped showing up. A junior data manager wonders whether both belong in the same category.

They do not, according to the clinical-trial-protocol skill in Anthropic's anthropics/healthcare repository, which drafts preliminary clinical trial protocols. The skill treats withdrawal as active: the participant declines. Loss to follow-up (LTFU) is passive: the participant cannot be contacted. The first man has withdrawn. The second person may become lost to follow-up, but the skill says a participant is not considered LTFU until all contact attempts are exhausted.

Step 3 of the skill has Claude state this distinction in protocol subsection 7.3, so the draft protocol keeps the two outcomes apart.